Reconciling a month of delivery notes for a bakery chain takes its agent about three hours when the work is spread across helpers. The developer doesn't want a stuck job lingering until the next day and has started sketching a watchdog timer.

Claude Managed Agents (beta) offers a simpler route. A dynamic workflow run, the multi-agent job that the agent writes and starts, has a lifetime of 24 hours by default, and the agent can set a shorter one. The developer asks for it in the system prompt. For a short job the line might read "Give the run a one-hour time limit." The value should be a few times longer than the work should take, and under 24 hours. One hour would be too short for the bakery's three-hour job, so its prompt says:

```text
Give the run a ten-hour time limit.
```